Suppose a developer starts a Claude Managed Agents (beta) session and only then decides that it needs a spending limit. That session can't receive one, since budgets are accepted at creation and can't be added later. The limit has to be chosen up front and included in the create request. With the Anthropic Rust SDK, the developer builds `cap` with an amount counted in cents ("2500" for $25.00), chains `.budget(BetaManagedAgentsBudget::limit(cap))` onto the `SessionCreateParams`, and then calls `client.beta().sessions().create(params)`.